**`budget_tokens` and its SDK names**

`budgetTokens` in the Java and PHP SDKs and `BudgetTokens` in the C# and Go SDKs are language-specific names for `budget_tokens`, an extended thinking parameter of the Claude API.

```text
Parameter:    budget_tokens
Java, PHP:    budgetTokens
C#, Go:       BudgetTokens
```

Whichever spelling your code uses, Claude 4.7 and later models respond to it with a 400 error. On Claude 4.6 and later models, move to adaptive thinking and control thinking depth with effort.